# The `read_page` tool in the beta Messages API browser toolset

The beta Messages API of the Claude Platform defines a browser toolset, a group of tools that act on browser tabs. One of them, `read_page`, describes a page as text. Its input type is `BetaBrowserReadPageInput`, and it returns a structured accessibility tree of the page. When a `ref` is supplied, it returns the subtree rooted at that element instead. The tree contains element references written like [ref_7], and later actions can use these references as their targets.

Four input parameters shape the read: `depth`, `filter`, `ref` and `tab_id`. Each one is optional and each one may be null.

The `depth` parameter is a number that sets the maximum depth of the tree. Its default is 15, and the smallest permitted value is 1.

The `filter` parameter has the type `BetaBrowserReadPageFilter` and decides which elements are included. It accepts two strings, which gives three behaviors in total. With no filter, the tree holds every visible element. With `"interactive"`, it holds interactive elements only. With `"all"`, it also takes in elements that lie outside the viewport. Leaving the filter out is therefore different from passing `"all"`.

The `ref` parameter is a string holding an element reference, and it marks where the read begins. If it is omitted, the read starts at the page root. The last parameter, `tab_id`, names the tab to act on.

Because none of the four is required, an empty input is a complete request:

```json
{}
```

It reads every visible element from the page root, to a maximum depth of 15.